**Q: What gets recorded per AI use case in the ai-governance-legal interview? Just yes or no?**

More than that. The cold-start interview of the ai-governance-legal plugin, in Anthropic's claude-for-legal repository, assigns each use case one of three statuses: approved, conditional or never.

A conditional use case gets a note on what it takes to proceed. The options the skill lists are a privacy review, an impact assessment, legal sign-off, use of a specific vendor only, a human-in-the-loop requirement, and disclosure to affected parties.

For a use case marked never, the interview captures why it is a hard no: a specific regulation, a company policy or a past incident.